Every official Model Context Protocol (MCP) SDK supports protocol compliance with type safety. It is one of four capabilities common to all ten SDKs, alongside creating MCP servers, building MCP clients, and supporting local and remote transport protocols. Compliance should be read together with the revision in use: SDKs adopt new protocol revisions on their own schedules, and each SDK's documentation states the revisions it supports.